A translation agency runs its glossary assistant's connection from two places, a Kubernetes cluster and a Docker Compose host. The cluster has the new credential, the host doesn't yet, and a manager wants the old one switched off today.

It's too early. Both are installs of the same MCP tunnel in Claude Enterprise, and the host's tunnel client still relies on the old connect token, which it read at startup. An install of the tunnel stack disconnects when its token is revoked, so revoking now would cut off the host.

The order is to leave the old token active, switch every install that uses it to the new token, and only when none uses it ask an Owner (Owner or Primary Owner) to revoke it. A leaked token is a different case: follow the response for a leaked credential instead.